# Questions about `javascript_exec` in the browser use tool

**What does it do?**
`javascript_exec` is a member tool of `browser_toolset_20260801`, the Claude API toolset that your application executes in its own browser. It runs JavaScript in the page's context and hands back, as text, whatever the last expression evaluates to.

**What form does the code take?**
The `text` input is an expression and contains no `return` statement. Counting links looks like this:

```javascript
document.querySelectorAll("a").length
```

**Why is it missing from a default setup?**
It is one of four members disabled by default. It and `file_upload` are off because they extend what a manipulated page could make Claude do. The other two, `read_console` and `read_network`, are off because not all automation stacks can provide those logs and because the logs bring in more page-controlled content.

**How is it turned on?**
Add it to the entry's `configs` object, and do so only when your executor implements it and the task calls for it. Members you leave out keep their defaults, so the entry names just the change:

```json
{
  "type": "browser_toolset_20260801",
  "configs": { "javascript_exec": { "enabled": true } }
}
```

The same mechanism withholds default members. An executor lacking key-hold control would add `"hold_key": { "enabled": false }`.

**What can the code reach?**
It has every privilege of the page, including its cookies, its storage, and same-origin requests.

**Which safeguards go with it?**
There are four. Enable the member only in sessions without credentials. Keep your domain allowlist active. Regard the value that comes back as untrusted input. Record the code Claude emits in a log.